A new postdoc, Farida, is drafting a short self-description to put at the top of her prompts to Claude and can't decide which details belong in it.

The Claude Academy course AI Fluency for Scientists (beta) offers a "just right" example of context, the information Claude reads before it replies:

```
I'm a postdoc in an academic lab and my work focuses on why breast tumors stop responding to hormone therapy, using patient-derived organoids and live imaging.
```

The sentence supplies three things. The question is why tumors stop responding to hormone therapy, the model system is patient-derived organoids, and the method is live imaging. With those, Claude can judge what is relevant, and it can still find something the person wouldn't have searched for. Farida can write her own version by substituting her question, model system and method.